Imani has just joined Anthropic's DevRel team and is drafting rough notes for a demo with Claude Code inside the GitHub repository anthropics/claude-code-playground. She wonders whether a scratch file can be looser than a finished one, since nobody outside has seen it yet.

The repository's `CLAUDE.md`, a file of working instructions for Claude, settles the question in its opening lines: "This repository is destined to be public. Treat every file as if it were already published." The instruction covers every file and makes no exception for drafts. The stated reason is that the repository is headed for the public. Imani's notes should therefore be written to the standard she would apply if strangers could read them today, and Claude is told to handle each file in the repository the same way.